Three people in one household are job hunting at once. A recent graduate has never been employed, his aunt wants weekend income on top of her office job, and his uncle is after full-time work paid by the hour. They wonder whether a single tool in Claude could serve all of them. According to its Claude marketplace listing, the Snagajob plugin is aimed at each of these cases: people looking for "a first job, a side gig, or a full-time hourly role." The plugin finds hourly and part-time jobs on Snagajob and filters them by location, industry and job type. Each relative can therefore narrow the search to the kind of role they want, check pay and hours in the chat, and go to Snagajob to apply.